An administrator opens his company's Claude Console organization and finds a workspace he never made, named "Claude Code". Curious, he tries to generate an API key in it for a small internal script and can't.

Both observations are expected behavior. The workspace appears automatically the first time a member of the Console organization signs in and Claude Code creates an API key for that person. In his case, a new hire had signed in to Claude Code the day before.

The "Claude Code" workspace is reserved exclusively for Claude Code authentication and usage, which is why he can't create API keys for it himself. His script can't get a key from this workspace. It is still useful to him as an administrator, since API organizations manage Claude Code spend through workspaces as well as the organization's spend limit.